A backend developer named Tomasz is writing a small HTTP client that collects files Claude produced in chats. He already holds the file ids but is unsure which method and address return the actual bytes.

Anthropic's Compliance API serves them from one URL. Tomasz sends a GET request to the host `https://api.anthropic.com` with the path `/v1/compliance/apps/chats/generated-files/{claude_gen_file_id}/content`. For an example id of `claude_gen_file_abc123`, the full address is:

```
https://api.anthropic.com/v1/compliance/apps/chats/generated-files/claude_gen_file_abc123/content
```

Two details of the path matter when he types it out. The segment `generated-files` uses a hyphen, although the field that lists the ids in chat messages, `generated_files`, uses an underscore. The path also ends in `/content`. The response holds the binary content of a file that the assistant created via tool use.